**My app reads price tags in wide photos of store shelves using Claude Opus 4.5. Would letting the model zoom actually help, and is there an example to copy?**

Letting Claude zoom has proven effective. The technique is to give Claude a crop tool or an agent skill so it can "zoom" in on the relevant regions of an image, which for you means individual price tags within the shelf photo. Testing has shown consistent uplift on image evaluations when Claude is able to do this.

It is a further boost on top of the improved vision that Claude Opus 4.5 and Claude Opus 4.6 have over previous Claude models. For an example to start from, Anthropic has created a crop tool recipe at https://platform.claude.com/cookbook/multimodal-crop-tool.